**Triage guide: you have a session ID and need to know what it is**

Suppose a ticket at a Claude Enterprise organization quotes a Compliance API session ID with no other context. The prefix shows which endpoint family returned it.

| Prefix | Family | Possible `product_surface` |
| --- | --- | --- |
| `clls_` | Local session, on a user's machine | `cowork`, `claude_code`, `claude_science`, `claude_in_chrome`, or a value beginning with `office_agents` |
| `cse_` | Remote session, in the cloud | `cowork_remote`, `claude_tag`, `claude_projects` |

**If the ID starts with `clls_`,** the user was signed in with a Claude Enterprise account in one of six places: Cowork in Claude Desktop; Claude Code (terminal, Claude Desktop, or IDE extension); the Claude Science desktop app; Claude for Microsoft 365 (Excel, PowerPoint, Word, Outlook); the Google Docs, Sheets, and Slides add-ins; or Claude in Chrome's classic side panel and scheduled shortcuts. Coverage is stable for Cowork (local and remote), Claude Code, and Claude for Microsoft 365, and in beta for the other products.

Next, pick the endpoint. `GET /v1/compliance/apps/sessions/local/{session_id}` returns that session's metadata, and `GET /v1/compliance/apps/sessions/local/{session_id}/messages` returns its transcript. The list at `GET /v1/compliance/apps/sessions/local` supplies metadata for many sessions. Each of the three requires a Compliance Access Key with the `read:compliance_user_data` scope.

**How long will the record exist?** Anthropic keeps local sessions for 6 years by default. A finite custom conversation retention period set by the organization replaces that default. With HIPAA readiness enabled the period is 30 days, and only Cowork and Claude Code sessions are returned. Remote sessions are also held by Anthropic, but they have no default period. OpenTelemetry logs for Cowork and Claude Code have no ID prefix, and they are retained on your infrastructure under your policies.

Apart from recognizing the prefix, handle `id` values as opaque strings, because the format might change without notice.